A bookkeeper has just linked Claude to the shared workspace of a firm she recently joined. She has two questions before she asks for real work: did the link succeed, and what is in there? As a newcomer, she does not want to disturb anyone's pages while finding out.

One slash command in the ActVox plugin for Claude answers both questions:

```
/actvox-status
```

It checks the ActVox connection and shows what the workspace holds. The command changes no pages, tasks or comments, so her colleagues' work stays as they left it. The plugin itself lets a user read and update a shared ActVox workspace from Claude with the permissions granted at sign-in, and `/actvox-status` gives the bookkeeper a way to look at the connection and the contents before she requests any update.